A property-management company moved its tenant helpdesk agent to a newer Claude model but kept instructions written for the old one. Replies run long, and the agent makes more tool calls than the requests seem to need.

Two prompt changes on the Claude API are worth making. The first is a prompt audit: reviewing the prompt against the model currently running. Anthropic tested this on two model upgrades and saved 14% on both. Quality held, improving on one of the two, and runs finished faster because they took fewer tool rounds.

The second change is asking for shorter answers. In Anthropic's measurement, output tokens dropped 39%, which brought cost down about 13%, with no loss in quality and quicker responses.

The helpdesk developer audits the prompt first, then adds an instruction for brief replies, checking cost per closed ticket after each edit.